**Q: Short version, please: what did Elation Health get out of moving to Claude?**

Anthropic's customer story lists three results for Elation Health, the primary care electronic health record (EHR) and billing platform. First, the median time to first insight for chart review fell by 61%. Second, usage of Clinical Insights, Elation's feature for searching and summarizing patient chart data, doubled after the feature was migrated to Claude. Third, prompt engineering became simpler, because the team removed workarounds that other model providers had needed. The model that runs Clinical Insights following the migration is Claude Haiku 4.5.